# Two filesystems: why a path check can pass and mean nothing

The browser toolset, in beta in the Claude Python and TypeScript SDKs, splits an agent across two places once it is deployed as recommended. The code that calls the Claude API stays out of the browser's container, because it holds the API key and the conversation. The toolset follows that code: both the tool runner and `tool_result` (TypeScript: `toolResult`) run it in the caller's process. The browser is then *remote*, meaning that it shares no filesystem with the SDK. Browsers reached at a DevTools URL and those from a hosted service are remote as well.

Some checks don't depend on files. The URL policy that vets navigation, request interception, and the `confirm` approval callable keep running in your process. A hosted browser narrows things further: egress and host isolation belong to the provider, your egress policy has no effect, and the driver's request hook is the single check you have on requests. Learn what that network can reach.

Path checks do depend on files. `BetaLocalFilePolicy` in Python and `BetaNodeFilePolicy` in TypeScript examine paths on the SDK's side, while the browser reads and writes on its own side. An approved path describes the wrong filesystem, and the SDK has no means of noticing that the browser is remote.

Two rules follow. `file_upload` stays off unless the driver has its own `BetaFilePolicy` that checks upload paths where the browser runs; such a policy vets each upload's paths and document IDs and decides whether Claude sees a download's path. Downloads are refused too, unless the browser's own host has the confined download setup.